Whether a household has enough cash for near-term capital calls has to be checked even if the advisor never said how much cash should stay in reserve. A missing threshold does not permit skipping the check or running it against no buffer at all. Instead, an assumed buffer is written out as a number, the known or expected calls are tested against it, and the brief closes by requesting the advisor's threshold. Claude receives these directions for the "Cash needed for upcoming calls" flag in alts-brief, a skill of Anthropic's Claude for Financial Advisors plugin.